**My Claude Managed Agent cloned the repo fine, but it can't push its commits. The token is a fine-grained PAT. What did I miss?**

Check the token's Contents permission. For a fine-grained GitHub Personal Access Token passed as the `authorization_token` of a `github_repository` resource, `Contents: Read` allows cloning only, which fits what you're seeing. `Contents: Read and write` is the level that allows pushing changes and creating pull requests.

You can put a read-write token on the running session with `client.beta.sessions.resources.update(resource_id, {session_id, authorization_token})`. If pull requests are the goal, the agent also needs GitHub MCP server access, since the mounted repository provides filesystem and git access only. For an agent that just reads code, `Contents: Read` is enough.